**Tool search, programmatic tool calling and compaction at Code with Claude**

"Getting more out of the Claude Platform," a session at Anthropic's Code with Claude event, named three platform capabilities for managing context: tool search, programmatic tool calling and compaction. It presented all three as ways to keep context lean for long-running agents. Attendees were told they would learn this through live demos, and managing context was one of the session's three advertised goals.